**`mcp.run(transport="stdio")`**

`mcp.run(transport="stdio")` starts a Model Context Protocol (MCP) server written with the Python SDK (2.4.0 or higher) over STDIO, meaning standard input and output. Here `mcp` is the server object that the tools are registered on. The call sits in a `main()` function invoked under the `if __name__ == "__main__":` guard. A STDIO server must never write to stdout, for example with `print()`, because that corrupts the JSON-RPC messages.

```python
def main():
    # Initialize and run the server
    mcp.run(transport="stdio")


if __name__ == "__main__":
    main()
```